The `multiagent` parameter of `client.beta.agents.create` configures a Claude Managed Agents (beta) coordinator, an agent that delegates to others within one session. Its `type` is `multiagent_20261001`. The `subagents` block lists the agents the coordinator can spawn in threads, and the `workflows` block lists those available to workflow runs, which handle work with many pieces. This Python value is passed as `multiagent=`, with `reviewer` and `test_writer` being agents created earlier:

```python
multiagent={"type": "multiagent_20261001",
            "subagents": {"type": "enabled",
                          "predefined_agents": [reviewer.id, test_writer.id, {"type": "self"}],
                          "inline_agents": {"type": "disabled"}},
            "workflows": {"type": "enabled", "predefined_agents": [reviewer.id],
                          "inline_agents": {"type": "disabled"}}}
```